Two brothers run a moving company and have not linked any payroll service to Claude. Reading the pay summary, the older one wonders why the tax row has words in it instead of a dollar amount, and whether the bottom figure is everything they owe.

Their run sheet follows the payroll-prep skill in Anthropic's Small Business plugin. When no payroll provider is connected, the employer taxes line reads "not available — no payroll provider connected" and the total is labeled gross wages only. The skill does this because it never allows an estimated tax figure, which would look precise and mislead an owner planning cash. According to the skill, Gusto and QuickBooks Payroll both supply the employer tax figure. If the brothers connected one of them, the sheet should show the figure and name whichever provider it came from.